`pause_turn` is a stop reason that the Claude API can return when a request uses server tools, the tools Anthropic runs, such as web search. The API executes those tool calls in a server-side agentic loop, and on a long-running turn it might pause the loop and respond with `stop_reason: "pause_turn"`. Passing the paused response back as-is in a subsequent request lets Claude continue its turn.